**New here. Is fine-grained tool streaming a separate API I have to call, or part of something I already use?**

It runs through the Messages API, where it has the status Available for all Claude models. Fine-grained tool streaming means a tool's input reaches you as Claude writes it, unbuffered and unvalidated. You make a streaming Messages request and flag the tool. With the Python SDK:

```python
import anthropic

client = anthropic.Anthropic()

with client.messages.stream(
    model="claude-opus-5-6",
    max_tokens=1024,
    tools=[{
        "name": "get_weather",
        "description": "Get current weather for a city",
        "eager_input_streaming": True,
        "input_schema": {
            "type": "object",
            "properties": {"city": {"type": "string"}},
            "required": ["city"],
        },
    }],
    messages=[{"role": "user", "content": "Weather in Rome?"}],
) as stream:
    for event in stream:
        if event.type == "content_block_delta" and event.delta.type == "input_json_delta":
            print(event.delta.partial_json, end="")
```

The fragments use the same streaming events as ordinary tool use, so each `input_json_delta` carries a `partial_json` string.